A junior developer at a publishing house is writing a helper that looks up which Slack channels a Claude Tag Bundle is attached to. Her notes contain several identifiers, including Slack channel IDs, and she isn't sure which one belongs in the URL.

The beta List Bundle Targets endpoint of the Claude API takes one path parameter, `bundle_id`. It is a string holding the Bundle's own identifier, and that identifier starts with `capp_`. The value with this prefix is the one to place in the path:

```
GET /v1/organizations/claude_tag/bundles/{bundle_id}/targets
```

She can add a check to her helper that the value begins with `capp_` before building the URL. The request then returns the Bundle Targets, which are the organization-owned Slack channels and workspaces the Bundle is attached to.